A 400 carrying `transcript_page_read_limit_exceeded` in `error.details.error_code` is a do-not-resend signal from the Claude Compliance API's `GET /v1/compliance/apps/sessions/local/{session_id}/messages`, which serves transcripts of sessions run on users' machines. The rule covers both sort orders: a failed newest-first request and a failed oldest-first request must each be left unrepeated. Reducing `limit` is not a reliable way around the error. What does apply, when the failed call used `order=desc`, is a fresh read of that session from the oldest message forward.